A folder of plugins loaded with `--plugin-dir` (Claude Code v2.1.265 or later) can change after startup in an interactive Claude Code session. A subfolder you add loads as a new plugin once its manifest exists, unless its name starts with `.`. Removing a subfolder unloads its plugin. The session shows a message for each change. If loading or unloading mid-conversation would invalidate the prompt cache, Claude Code holds the change, and the message tells you to run `/reload-plugins` to apply it.